Chats and uploads show up, but not a single sign-in. That is what a developer at a school-meals supplier sees when she builds a "who used Claude today" panel for one subsidiary and narrows her query by that subsidiary's organization ID.

The gap comes from how the Compliance API Activity Feed treats the `organization_ids[]` filter. A request that filters by `organization_ids[]` does not return activities that belong to an account, so that parameter is the wrong tool for her panel's sign-in row.

To read an organization's sign-ins and sign-outs, she uses a key restricted to that organization. She obtains such a key for the subsidiary, with the `read:compliance_activities` scope, sends it in the `x-api-key` header to `GET https://api.anthropic.com/v1/compliance/activities`, and leaves `organization_ids[]` out of the request.